**Recording something in one handler and showing it in another**

Diego, a computer science student, is curious how many tools Claude Code calls while solving his assignments' build errors. He has been scrolling back through transcripts and tallying by hand. His plan is to write a counter to a temporary file and read it from a second script.

A mod makes the file unnecessary. A mod is a Claude Code plugin whose hooks, meaning its JavaScript or TypeScript event handlers, run inside Claude Code and share the variables in the mod's file. Whatever one hook records, another hook can show. Diego needs two of them: one that adds to a variable on each tool call, and one that displays the count beside the spinner. These are a mod's hooks, which differ from settings hooks, the shell commands, HTTP requests, or prompts configured in a settings file.